**I'm new on the finance team and still learning how our Cube model is laid out. Could Claude help me look around it?**

It can, if Claude is connected through the Cube MCP server offered in the Cube Software listing on the Claude marketplace. The listing calls this capability "Explore your model." Claude can look at the companies in your Cube financial model, the chart of accounts, and the dimensions by which the data is organized. The dimensions named as examples are Department, Entity, Product, Time and Scenario. The server's tool list includes `list_companies`, `get_chart_of_accounts` and `get_dimension_children`. According to the listing, your Cube permissions are enforced on every request, including these exploratory ones.